A developer building a catalog helper for a university library has created a tunnel to her private MCP server and started the proxy. Nothing connects, and when she tries to attach the server to an agent, her tunnel is missing from the list of choices.

The thing to check is the tunnel's certificates. With MCP tunnels on Claude Platform (research preview), Anthropic verifies inner TLS to the proxy against the CA certificates registered on that tunnel. A tunnel with no active certificate cannot accept connections, and it stays out of the agent MCP server picker until one is registered.

She opens the tunnel's detail page in the Claude Console and looks at the **Certificates** section. If no active certificate is listed, she clicks **Add certificate** and supplies her CA certificate. With programmatic access set up, the tunnel stack would generate and register the CA certificate automatically.